The analyzing-financial-statements skill, a custom skill for Claude in Anthropic's claude-cookbooks repository, includes five valuation ratios: P/E (price-to-earnings), P/B (price-to-book), P/S (price-to-sales), EV/EBITDA (enterprise value to earnings before interest, taxes, depreciation and amortization) and PEG (price/earnings-to-growth). It also includes three per-share metrics, which are EPS (earnings per share), book value per share and dividend per share.